# Worked example: two Claude Code errors on one Windows machine

A developer wants to try a skill named `/my-skill` in an interactive Claude Code session.

**First attempt.** She opens PowerShell ISE, types `claude`, and gets:

```text
Error: Input must be provided either through stdin or as a prompt argument when using --print
```

She never passed `--print`. The explanation is the console: PowerShell ISE isn't a real terminal, and bare `claude` needs stdout to be a terminal before it will start the interactive UI. Lacking one, it runs non-interactively, the same mode as `claude -p`, where a prompt is required. Redirecting stdout or using some IDE output panes has the same effect. She reopens in Windows Terminal and the interface starts. The PowerShell console or her IDE's integrated terminal would also have served.

**Second attempt.** She runs `/my-skill` and sees a message beginning `No shell command in /my-skill was run` and ending with this line:

```text
build.sh --target�dist
```

The skill file contains a dynamic context command, a shell command written in the form `` !`<command>` ``, and the tool that would run it refused one of its characters. The `�` marks the position: between `--target` and `dist`.

**Narrowing the suspects.** The Bash tool and the PowerShell tool both refuse raw control characters, with tab and newline as the exceptions. If the PowerShell tool is the one refusing, U+FEFF and U+180E are candidates too.

**Resolution.** She opens the skill file, finds an unprintable character at the marked spot, removes it, and invokes the skill again. Had the file been clean, the next places to inspect would have been the arguments and options substituted into it.